Enterprise Frontier Safeguards (EFS) held only for an organization's own use, now or in the past, calls for an extra check before the company continues setup to offer EFS to customers on Claude Platform. Its Anthropic account team has to confirm that the company can offer EFS to its customers. A company with no account team contacts the Anthropic sales team at claude.com/contact-sales.